A university IT developer builds a dashboard of documents that staff upload to Claude and plans to mark a file "verified unrestricted" whenever none of its tags hit the blocklist. That wording claims more than the data supports.

The data comes from Inference hooks, the Claude Enterprise feature in which your AI security server gives allow or deny verdicts. With file checks (beta), each covered upload produces a file frame. When its `sensitivity_labels.type` is `found`, the `labels` list holds the Microsoft Purview sensitivity labels that Anthropic found, but the list can be empty or incomplete. A miss against the blocklist doesn't show that the file is free of the university's labels.

The empty case needs its own branch: if `labels` has no entries, the server should apply whatever policy the university has for unlabeled files. "No blocked label found" is the accurate dashboard text.